Shift+F10 opens a slide's menu from the list of thumbnails in Claude Slides, the artifact template for presentations in Claude. On Windows, the Menu key does the same; some keyboards have it between the right Alt and Ctrl keys. The menu includes "Duplicate slide," "Add slide after," "Move left," "Move right," "Skip slide," and "Delete slide." Of these, "Move left" and "Move right" are how you reorder slides from the keyboard.